Two kinds of cell are calculated in an advisor's pre-meeting portfolio tables: +/- and Drift, each a subtraction between the pair of quoted figures next to it. Everything else, meaning returns, benchmark returns, targets and current weights, is copied as delivered. A gap shows "— pending [connector]", including in a difference cell that depends on it, rather than an estimate or an empty cell that looks like zero. An unstated net or gross fee basis shows "— basis not stated by [connector]". These are the Portfolio Review rules of `/pre-meeting` in Anthropic's Claude for Financial Advisors plugin.